**What outlives what: resource lifetimes in Claude Managed Agents**

Several resources in Claude Managed Agents (beta) are linked, but they end at different moments. A vault is an end user's collection of third-party credentials, and a session is a stateful resource that can reference a vault when it is created. Following a single request, `POST /v1/vaults/{id}/archive`, shows how their lifetimes separate.

Secrets are the shortest-lived. The call cascades through the vault and purges the secret of every credential in it, with no per-credential request needed.

Records last longer than the secrets they described. After the cascade they are retained so that they can be audited.

A running session outlasts the archive call too. Archiving the vault does not terminate it, and it continues. The session is still affected, though: credentials are re-resolved periodically, so archival takes effect in running sessions without a restart. What ends outright is the ability to start new work with that vault, since a session created later with a reference to it fails.

Transcripts have a lifetime that the developer controls. They persist until the developer deletes them, so retiring a vault is no substitute for removing a transcript.

This persistence sits alongside the platform's data handling status. Vaults are not eligible for zero data retention (ZDR), and self-hosted Managed Agents under Legacy ZDR is the only exception. HIPAA eligibility is absent as well, for vaults and for all other Managed Agents sub-features.